**Sentry triage quickstart, sending the report to Slack: the webhook pattern is in the neighbouring Slack quickstart, right?**

Yes. In the GitHub repository anthropics/claude-quickstarts, the production notes of the Sentry triage quickstart (`managed-agents/sentry`) point to `../slack`, the sibling Managed Agents quickstart, as the one that has the webhook pattern. The Sentry agent leaves `TRIAGE_REPORT.md` in the session's files rather than sending it anywhere. The delivery route that the notes recommend is to register a `session.status_idled` webhook, download the report, and post it to Slack, with the `../slack` quickstart as the reference for the webhook part.